To keep histories tidy, the engineer behind a warehouse inventory chatbot strips old "tell the user what you're doing" nudges out of the conversation before each request. Since moving to Claude Fable 5.2, those requests come back as errors.

Removing or rewording a past reminder edits an earlier turn, which invalidates the thinking blocks after it. By default, the Messages API then rejects the request. Every reminder has to remain in `messages`, unchanged, on later requests.

For a reminder meant for one turn, Claude Platform offers the turn-scoped system message. The harness appends it after the latest tool results with `clear_at: "next_user_message"`. This feature is in beta, requires the `mid-conversation-system-clear-at-2026-08-21` header, and works where the platform supports mid-conversation system messages. The engineer deletes the cleanup step and leaves each sent reminder exactly as it was.